Once a year, an aquarium-supplies wholesaler has Claude Opus 5.5 regenerate its full printed catalogue. The text runs past 128K tokens, so the developer asks for it in two halves and glues them together by hand, fixing the numbering where they meet.

That 128K ceiling belongs to the synchronous Messages API. A catalogue that nobody reads until morning can go through the Message Batches API instead, where Claude Opus 5.5 can produce up to 300k output tokens. The larger limit is a beta feature, and the batch has to carry this beta header:

```
output-300k-2026-03-24
```

Both pieces are needed: the Message Batches API as the route, and the header to lift the cap. Calls to `claude-opus-5-5` over the synchronous Messages API stay at 128K tokens of output.